**Q: I'm skimming the Canopy spec and want the fixed vocabularies, like issue types and roles. Where do those live and what are the values?**

They are five Zod enums in `shared/src/schemas/common.ts`, as written in the Canopy build plan (the specification for a JIRA-like app in Anthropic's archived riv2025-long-horizon-coding-agent-demo repository). They cover issue types, priorities, sprint states, status categories and user roles:

```typescript
export const IssueType = z.enum(['Epic', 'Story', 'Bug', 'Task', 'Sub-task']);
export const Priority = z.enum(['Highest', 'High', 'Medium', 'Low', 'Lowest']);
export const SprintStatus = z.enum(['future', 'active', 'completed']);
export const StatusCategory = z.enum(['todo', 'in_progress', 'done']);
export const UserRole = z.enum(['admin', 'member', 'viewer']);
```

Note the casing: issue types and priorities are capitalized, while sprint status, status category and role values are lowercase.